A string value is a spot where JSON from Claude structured outputs can be ended prematurely by text that you configured yourself, because the schema permits that text there. Where the schema doesn't permit it, the same text is treated as non-matching output. The configured text is a stop sequence. Since a response that ends this way may be incomplete, parse the JSON only when `stop_reason` is `end_turn`.